Two engineers who founded an orthopedic hardware startup can describe their product to the millimeter, but they don't know what else a study protocol should say about it.

For device protocols, the clinical-trial-protocol skill in Anthropic's healthcare plugin has Claude write a Device Background of about 150 lines as subsection C of Section 2.2. It has four parts. C1, Device Description (40 lines), covers size, weight, dimensions and materials, components and their functions, principle of operation, intended use per proposed labeling, and a summary of the Instructions for Use. C2, Regulatory Classification (30 lines), places the device with the FDA.

C3, Predicate Device(s) (40 lines), is written only if the 510(k) pathway applies, and it compares the product with the device to which it claims substantial equivalence. C4 (40 lines) reports clinical experience with predicate or similar devices.